A backend developer at an insurance software company has downloaded the configuration file for the Helm chart that will connect Claude to her team's internal MCP (Model Context Protocol) servers. She can't yet see how incoming requests will know which of her servers to go to.

In a Helm deployment of MCP Tunnels, which is in private beta, that mapping is set with routes. She edits `values.yaml` and adds at least one route under `gateway.config.routes`. Each route maps a subdomain prefix to the URL of an upstream MCP server. The MCP Gateway, the Anthropic-provided component in her network, sends each request to the correct MCP server based on its subdomain, so these routes tell it where her servers are. The comments in the default values file explain each field.